**Picking a 5-series model for debugging or agent work**

A developer who wants Claude to reason before replying on multi-step tasks has thirteen Claude 5-series IDs to choose from. Haiku offers `claude-haiku-5-5`. Sonnet offers `claude-sonnet-5`, `claude-sonnet-5-5` and `claude-sonnet-5-6`, and Opus offers `claude-opus-5`, `claude-opus-5-5` and `claude-opus-5-6`. Mythos contributes `claude-mythos-5`, `claude-mythos-5-1` and `claude-mythos-5-2`, while Fable contributes `claude-fable-5`, `claude-fable-5-1` and `claude-fable-5-2`. Together with `claude-mythos-preview`, all of them support the Claude Platform feature called thinking.